Business-pulse, a skill in Anthropic's small-business plugin, specifies the layout of its HTML pulse page. Cash balance, month-to-date (MTD) revenue and weighted pipeline appear as stat tiles, with their deltas as context lines. Each section's green, yellow or red status becomes a status pill labeled good, warn or critical. Watch-list risks are laid out in a table with tabular-nums amount columns. The #1 Priority has a panel of its own at the top, and unavailable connectors are listed in one quiet appendix line.